**Q: My upload to the Plugins API failed. Where in the response do I find the actual reason?**

For Create Plugin Version (`POST /v1/organizations/plugins/{plugin_id}/versions`), part of the Plugins API for Claude Enterprise organizations, read `error.details.error_code` in the response body. That field carries the endpoint's specific codes: `cmek_key_disabled`, `cmek_key_network_blocked` and `unsupported_charset` (HTTP 400), `sandbox_egress_restricted` (403), `skill_name_taken` (409) and `registration_pending` (503). Don't write a handler that assumes every failure is one of those six. As with any method of the API, the call can also come back with one of the general HTTP errors, so keep a fallback path for those. The Plugins API is not available to Claude Platform (Claude Console) organizations or to organizations with HIPAA readiness enabled.